Tomás organises a charity fun run and has a finished shirt design. His headache is sizes: forty volunteers, and last year he guessed wrong for half of them. He also wonders whether supporters could buy shirts on their own.

Merch Maker, a plugin on the Claude marketplace, lists three ways to finish once designs are ready. The user can order for themselves or the team, share a group-buy link so everyone picks their own size, or publish a small storefront. For the volunteers, the group-buy link removes the guessing, since each person chooses their size. For supporters, a small storefront is the option to consider. If Tomás would rather buy everything himself in one go, he can place the order for the team.